**Questions and answers for administrators: the Claude Code 2.1.269 release**

*Can our OpenTelemetry data show which repository activity came from?*
Yes. Claude Code 2.1.269 added `OTEL_METRICS_INCLUDE_REPOSITORY`, which puts `vcs.*` repository attributes on OpenTelemetry metrics and events. For commit events, the `vcs.ref.head.*` attributes come with `OTEL_LOG_TOOL_DETAILS`.

*Can developers change managed permission rules from VS Code?*
Not through the new dialog. The VS Code extension gained a Permission rules dialog in this release. It lists rules and adds or removes them in user, project and local settings. Managed rules remain read-only there, and so do session-only rules and rules set by startup options.

*What guards against an accidental change to our GitHub connection?*
Claude Tag's admin settings now show a confirmation dialog before Connect all or Disconnect is carried out on a GitHub installation. The stated purpose is to guard against accidental organization-wide changes.

*Do scheduled routines in Slack always start a new channel message?*
No longer. Claude Tag's scheduled routines in Slack channels used to post a new top-level message on every run. A routine run can now reply in an existing thread.

*A Free-plan user once saw "Disabled by org admin" at claude.ai/code. What do they see now?*
Claude Code on the web sends Free-plan users to the plans page, which has a path to upgrade. The earlier page gave them no way forward.

*Can a user retract a message in a cloud session?*
A queued message can be taken back before Claude reads it. Removing it from the queue, or pressing Esc or Up, returns its text to the message box.